**The `user.message` event on Amazon Bedrock**

`user.message` is the event type for a user message in the conversation of a Managed Agents session on Amazon Bedrock (beta). Its `id` is a unique identifier that starts with `sevt_`. Its `content` is an array whose items can be text, image, document or redacted blocks. Its `sent_by` field identifies the caller that sent the event and is null when no sender was recorded.